A field researcher uses Claude Code over an unreliable connection, often on a headless machine. Her MCP servers sometimes fail to come up after a brief network drop, and a browser sign-in window is no use where there is no display.

Claude Code 2.1.191 made three MCP improvements that apply. Capability discovery, meaning the `tools/list`, `prompts/list` and `resources/list` requests, now retries transient network errors with short backoff. For MCP OAuth, discovery and token requests retry once after transient network errors. And headless environments skip the browser popup and go straight to the paste-the-URL prompt.

The retry rules differ: capability discovery uses short backoff, while OAuth discovery and token requests get a single retry. Both cover transient network errors.